Excel keeps warning a private credit analyst that his formulas depend on themselves. The trouble started when he linked the cost of borrowing to what the company still owes at the end of each period.

Anthropic's lbo-model skill, from the model-builder plugin in the financial-services GitHub repository, explains this problem in LBO (Leveraged Buyout) models. Interest calculations can create circular references when they point to balances that cash flows affect. The skill describes the chain this way:

```
Interest → Cash Flow → Paydown → Ending Balance
```

If interest uses the ending balance, the last link feeds the first and the chain circles back. The skill breaks the loop by calculating interest on the Beginning Balance, and it rules out both the average balance and the ending balance for this purpose. For the analyst, that means repointing the interest formula to each period's opening debt figure.